Two long identifiers come back after Chen uploads a plugin update, and she is unsure which belongs in the URL of her next upload and which belongs in her release log.

Their prefixes tell them apart. Create Plugin Version, part of the Plugins API for Claude Enterprise organizations, returns a PluginVersion object describing the stored version. An example response includes:

```json
{
  "id": "pluginver_01KaZmQpRsTuVwXyZ2b4c6d8",
  "plugin_id": "plugin_01JyHfbRkZvD1gW7oTqXc3Ne",
  "type": "plugin_version"
}
```

The `id` field, shown here with the prefix `pluginver_`, is the ID of the version she just added, so it suits her release log. The `plugin_id` field, prefixed `plugin_`, is the ID of the Plugin itself. That second value fills the path parameter in `POST /v1/organizations/plugins/{plugin_id}/versions` when she uploads the next version.